**Q:** If my session hits its budget halfway through a workflow run, is the run dead? I'd hate to start 300 documents over.

**A:** The run is paused, not ended. In Claude Managed Agents (beta), dynamic workflow runs pause when the session reaches its budget, and runs that the budget paused resume when you raise or remove the budget. On the primary thread's stream, `workflow_run.status_idle` marks a paused run, though the event doesn't say why it paused. `workflow_run.status_running` is sent again on each resume after a pause at the budget. When raising the cap, remember that `max_list_cost.amount` is in cents, so `"25000"` means $250.00.